A user who wants a chart or diagram adjusted, or who wants to go deeper into what it shows, can ask for that in the same chat once Claude has created it. Anthropic described this ability on March 12, 2026: Claude revises its own custom visuals as the discussion moves along. It belongs to the beta feature in which Claude builds charts, diagrams and other visualizations in-line in its responses.